"Require SSO for Console" and "Require SSO for Claude" are two toggles that make single sign-on (SSO) mandatory once it has been set up. Both sit in the Authentication section of the Organization and access page, and an organization can turn on either one or both. SSO is available for Team plans, Enterprise plans and Claude Console organizations. Users who are not correctly assigned to the Anthropic app in the Identity Provider might be unable to log in after enforcement.